**Q: Can I tell from telemetry when Claude for Word summarized a long chat, and why it did?**

Yes. Look for `agent.compaction` spans on your custom OpenTelemetry collector (available for Claude Enterprise and direct-provider deployments). The Claude for M365 add-in emits one per automatic conversation summarization when context nears the window limit. It is a child of `agent.query`, the turn's root span, with SpanKind `CLIENT`.

`compaction.pre_tokens` and `compaction.post_tokens` give the token counts before and after, `compaction.tokens_saved` gives the difference, and `compaction.success` is a Boolean. The span also carries `office.platform` and `office.version`.

The reason is in `compaction.trigger`: `reactive` means the request was too long, and `proactive` means the summary ran ahead of that.